**Omni Analytics: a Claude plugin built on a semantic model**

Omni Analytics is a plugin in the Claude marketplace. Its tagline states its purpose in one line: "Ask questions about your business through Omni's semantic model." The semantic model is Omni's, and it is what a user's business questions go through when they are asked with this plugin.

The plugin's listing makes a claim about consistency. It says that each workflow a person builds in Claude draws on the same governed data, and that analytics therefore stays consistent across the organization. By that account, two colleagues who build separate workflows with the plugin are both working from one body of governed data.

The plugin's tools are the named operations that it brings to Claude, and Omni Analytics lists 24 of them. Four appear at the head of the list: `askOmni`, `getData`, `runQuery` and `runSavedQuery`. Further down are two tools that begin with "pick", `pickModel` and `pickTopic`, followed by `listBranches`.

The last five entries in the list refer by name to context files, skills, LLMs and usage analytics. They are `listContextFiles`, `getContextFile`, `listSkills`, `listLlms` and `queryUsageAnalytics`. The first two form a pair, one with a "list" prefix and one with a "get" prefix, both naming context files. The final entry, `queryUsageAnalytics`, is the only one of the 24 tools whose name starts with "query".